The file `quality-management.md` is a reference document in the rest-api skill of the Zoom plugin, which sits under `partner-built/zoom-plugin` in Anthropic's knowledge-work-plugins GitHub repository. Its full path is `partner-built/zoom-plugin/skills/rest-api/references/quality-management.md`. The file calls itself the "Authoritative endpoint inventory for Quality Management" and states that it mirrors the official Zoom API Hub OpenAPI document for that product area.